A construction scheduling app describes each task as something that can hold subtasks, which are tasks themselves. Claude had been calling the `create_task` tool without trouble until the developer let Claude's scripts call it too. Now every request is rejected.

The switch she flipped is programmatic tool calling, in which Claude writes code that calls your tools inside a code execution container (tool version `code_execution_20260120` or later). It cannot be enabled for a custom tool whose `input_schema` contains a recursive `$ref`, meaning a reference cycle such as a schema that refers to itself. Listing a code execution version in that tool's `allowed_callers` makes the Claude API fail the request with a `400 invalid_request_error` whose message contains:

```text
Circular $ref detected
```

The same schema is accepted for direct tool calling, which explains why it worked before. She can keep the tool direct-only or remove the cycle.